`sandbox.enabled` is the Claude Code setting that turns on sandboxing, and it is how the sessions started by a Remote Control server get sandboxed. Set `sandbox.enabled` to `true` in a Claude Code settings file. A command-line flag can't replace it: `claude remote-control`, the command that starts the server, does not accept `--sandbox`, and passing that flag makes the server exit with code 1 instead of starting.